**Four kinds of legal practice in Claude for Legal**

Four categories are available for telling Anthropic's Claude for Legal plugins what kind of practice a user works in. A solo practitioner or small firm has one category, and a midsize or large firm has another. In-house is the third. The fourth is labeled "Government/legal aid/clinic". These are the choices listed for the "Practice setting" field at the top of the Company Profile template, whose completed version every Claude for Legal plugin shares.